Comparing two tool-result clearing configurations in the Claude API doesn't require guesswork, because the response itself states the count of tool uses cleared and the number of tokens removed. A developer testing different `trigger` and `keep` values for the `clear_tool_uses_20250919` edit (beta `context-management-2025-06-27`) can read those figures after each request that triggers clearing. They are found in the response field `context_management.applied_edits`.